Claude can begin a working session in a Slack channel without anyone having addressed it first. Such a session isn't free: it draws on the organization's usage balance. In Claude Tag's breakdown of channel spend by kind of work, at `claude.ai/analytics/claude-tag`, work that Claude picked up or started unprompted is labeled **Proactive**. Turning off a channel's **Respond automatically** setting stops Claude from starting that work there.